Two colleagues at a logistics company are stuck at the login step of Claude Duet for Mac. Daniel's Mac runs macOS 27 with Reduced Security, and he can't sign in. Hana uses the company's single sign-on, which must go through one particular browser, and her attempt never completes.

Both should use Claude Duet on the web at claude.ai/duet. When a Mac uses Reduced Security on macOS 27 and sign-in fails, the web address is the route to take. When an organization requires a specific browser for single sign-on, sign-in may not finish in the app, and claude.ai/duet is the option for now.

The web version uses the same account, chats, and tasks as the Mac app, so their existing work is available there.